**Decision guide: when should the Anthropic Java SDK check response types?**

A Claude API response can, in principle, contain a value whose type differs from what the Java SDK's classes expect. The SDK offers four ways to handle type checking, which differ in timing and scope.

**Keep the default** if it is acceptable for a mismatch to surface late. No exception is raised when the response arrives. `AnthropicInvalidDataException` is thrown only if the program directly reads the badly typed property.

**Call `validate()`** when you want one particular response object checked in full before using it:

```java
Message message = client.messages().create(params).validate();
```

**Pass a request option** when the setting belongs to a single call. The class is `com.anthropic.core.RequestOptions`, and it goes in as the second argument:

```java
Message message = client
    .messages()
    .create(params, RequestOptions.builder()
        .responseValidation(true)
        .build());
```

**Configure the client** when validation should be the default for every method call:

```java
AnthropicClient client = AnthropicOkHttpClient.builder()
    .fromEnv()
    .responseValidation(true)
    .build();
```

The builder method has the same name, `responseValidation(true)`, at both the request level and the client level.

Some programs need to use a value of an unexpected type. For those, read the property as a `JsonField`, the raw form returned by underscore-prefixed methods such as `_id()`, and try converting it to your own class:

```java
JsonField<String> id = client.messages().create(params)._id();
Optional<MyClass> myObject = id.asUnknown().map(value -> value.convert(MyClass.class));
```

Here `MyClass` is an application-defined type, and the conversion is meant for values that did not come in the documented type.